Twelve to twenty-four months of stock price performance, drawn as a line chart and compared with a benchmark, appear on the first page of an initiation report built with Anthropic's equity-research plugin. The chart is labeled Figure 1. Like all charts in the report, it must carry a figure number and a source line, for example "Source: Company data, [Firm Name] estimates." These requirements come from the initiating-coverage skill's report template in the anthropics/financial-services repository.